**Replace IP Allowlist: retrying after an error**

Replace IP Allowlist, the Claude API's beta endpoint `POST /v1/organizations/ip_allowlist`, can report an error even though the new list was saved. The reason is that an SDK can retry a request by itself, so the error the caller sees may follow an earlier attempt that applied. Before retrying, wait a few seconds and read the organization's IP allowlist to see what it holds.